Ines wants Claude Code to refuse to start when her local database is down. Her `SessionStart` hook, a script that runs automatically when a session begins, exits with code 2. The session opens anyway.

Exit code 2 can't block `SessionStart`, `SessionEnd`, `SubagentStart`, `CwdChanged`, `FileChanged`, `PostCompact`, or `PostModelSwitch`. On these events it only shows stderr to the user.

For `SessionStart`, `SubagentStart`, and `PostModelSwitch`, the session or subagent proceeds. If the hook is synchronous, its stderr appears under a `<hook name> hook failed` notice in the terminal transcript. For `SubagentStart`, the notice is in the subagent's transcript.

Ines keeps her script as a warning and moves the actual gate to an event that can block, such as `UserPromptSubmit` or `PreToolUse`.